After a concert sells out, a ticketing assistant should stop offering its seat-reservation tool. The developer filters that tool out of the request, and the API reports `tool_set_changed` for conversations already under way.

With preserved thinking on the Claude API, the `tools` array belongs to the record that the prefix check verifies before an earlier `thinking` block is accepted, so a definition must never be deleted from it mid-conversation. The tool is withdrawn in an append-only way:

1. Leave the definition in `tools` exactly as first sent.
2. Send a `tool_removal` block to withdraw it.
3. If the model calls the tool anyway, return an ordinary "not available" error.

`tool_removal` depends on mid-conversation `role: "system"` messages, which some models, such as Claude Sonnet 5, do not accept.